Editor auto-complete offers two classes with "Bedrock" in the name, and the developer of a sheet-music practice coach can't tell which to import. Her company reaches Claude through Amazon Bedrock, and the architecture notes mention `InvokeModel`.

That word settles it. With the Anthropic Python SDK, the Bedrock endpoint in use determines the client class. `AnthropicBedrock` goes with the `InvokeModel` API on the `bedrock-runtime` endpoint. `AnthropicBedrockMantle` goes with the `bedrock-mantle` endpoint. Since the practice coach relies on `InvokeModel`, she imports the first one:

```python
from anthropic import AnthropicBedrock
```

Had the notes named `bedrock-mantle`, the line would read `from anthropic import AnthropicBedrockMantle`. The install step is identical for either class: `pip install "anthropic[bedrock]"`.